"Which of our restaurant chains used the menu translator most this quarter?" a product manager asks. The chains have linked their Claude organizations through the app's Claude Platform OAuth integration (beta), and the developer was about to build a reporting script.

The Claude Console already answers much of this. The User profiles page, at platform.claude.com/customers/user-profiles, shows each user profile (the record the app owner created for a customer) with three figures over the last 28 days: **Requests**, **Tokens** and **Your spend**. Clicking a chain's profile opens its usage over the last 7, 28 or 90 days, so the 90-day view suits the manager's question. For a plain roster of who is linked, the app's **Overview** tab lists its linked customers too. The figures refresh about once an hour.